Which feature should a developer reach for first when a chat built on the Claude API has run so long that it is close to filling the context window? The window is the model's working memory, and it has a token limit that an expanding conversation will approach sooner or later. Agentic workflows face the same constraint. For both cases, the primary approach to context management is server-side compaction.